**I saw `execution_identity` mentioned for Managed Agents. When did the TypeScript AWS package pick that up?**

`execution_identity` was added to Managed Agents agents in version 0.8.0 of the AWS SDK package in Anthropic's TypeScript SDK repository (`packages/aws-sdk` in `anthropic-sdk-typescript`). The release date was 2026-10-14, and the addition was listed as an API feature. Version 0.8.0 also brought native support for OpenTelemetry tracing in the client, which is worth knowing before you upgrade for `execution_identity`: if your app registers a global tracer provider, the SDK will create spans with it after the upgrade.